Executing an agent's custom tool calls on your own host might seem to need a public URL for the platform to contact, but Claude Managed Agents requires none. Both directions use connections that your process makes with its Anthropic API key. Requests come in as `agent.custom_tool_use` events over the already open SSE stream, and results leave as `user.custom_tool_result` events via `events.send()`. No unauthenticated listener exists, because that process, the orchestrator, acts purely as a client.